Requesting a refresh token is a matter for the client and the Authorization Server, and the resource has no part in it. Because `offline_access` serves that purpose rather than describing a particular resource, a Model Context Protocol (MCP) server is advised to omit it from the `scopes_supported` list in its Protected Resource Metadata. Listing it would wrongly imply that the resource requires refresh tokens. This SHOULD NOT guidance comes from SEP-2207, an MCP proposal dated 2026-02-04 that is kept as a historical record subordinate to the current specification and changelog.